**Q: Nightly job sends Claude Opus 4.5 hard analysis prompts with `budget_tokens` at 48,000, and I'm worried about timeouts. Recommended approach?**

Send them through batch processing. With extended thinking, the deprecated mode where a request sets `thinking.type: "enabled"` and a fixed `budget_tokens`, the line to remember is 32,000 tokens. Budgets over that size make for long requests that risk timing out, and batch processing is the advised way to avoid it. Your 48,000 is well past the line.

It's also worth testing whether the job needs that much. Larger budgets bring diminishing returns and more latency, and `usage.output_tokens_details.thinking_tokens` shows how much Claude Opus 4.5 really used. Whatever budget you settle on must stay below `max_tokens`.